**How to ask Claude Code for a subagent in conversation**

Claude Code often spawns subagents, which are isolated Claude instances with their own context windows, without being told to. Users can also direct that behavior explicitly or define reusable specialists for automatic delegation. Anthropic's guide calls asking in conversation the most flexible method, and it works in every Claude Code interface: terminal, VS Code, JetBrains, the web and desktop applications.

**Step 1: Ask in plain language.** The guide lists phrasings that reliably invoke subagents, including:

- "Use a subagent to explore how authentication works in this codebase"
- "Have a separate agent review this code for security issues"
- "Spin up subagents to fix these TypeScript errors across the different packages"

**Step 2: Scope the task clearly.** "Explore how payments work" beats "explore everything."

**Step 3: Request parallel execution when tasks are independent.** Say "these can run in parallel" or "work on all three simultaneously."

**Step 4: State what should come back.** Summaries, specific findings and recommendations are all options, and the guide notes that naming the output format helps Claude deliver it.

**Step 5: Ask for fresh context if unbiased analysis matters.** The suggested wording is "Use a subagent that does not see our previous discussion."

**Step 6: Move slow work out of the way.** When a subagent is taking a while, Ctrl+B sends it to the background. The conversation can continue while it runs, and its results surface automatically when it finishes. To see anything running in the background, use the `/tasks` command.